**My upload to the Claude API came back with a 400. I assumed that always means my request is malformed, but it looks fine. How do I tell what went wrong?**

Read the response body, since the status alone won't distinguish the cases. The Upload File endpoint (`POST /v1/files`) has five specific errors that all use HTTP status 400, and each one is identified by the value at `error.details.error_code`:

- `claude_code_key_creator_not_member`
- `cmek_key_disabled`
- `cmek_key_network_blocked`
- `organization_on_hold`
- `storage_quota_exceeded`

Have your code branch on `error.details.error_code` to tell them apart. Keep a fallback path as well, because this list isn't everything the call can return: like any method in the Claude API, the upload endpoint can also respond with the API's general HTTP errors.